# Code review: a hooks module for a Claude Code mod

A teammate submitted this JavaScript `hooks/register.js`. It is the hooks module of a Claude Code mod, a plugin whose event handlers (hooks) run inside Claude Code.

```javascript
let calls = 0

export function register(on) {
  on('tool.call', async ($, e, next) => {
    calls += 1
    $.ui.invalidate('ui.render')
    return next(e)
  })

  on('ui.render', { component: 'Spinner' }, async ($, e, next) => {
    return next({ ...e, props: { ...e.props, suffix: ' · tool calls: ' + calls + '…' } })
  })
}
```

**Entry point.** Exporting `register(on)` is correct. Claude Code invokes it a single time, at load.

**Shared state.** `let calls = 0` sits at the top level, so both hooks work with the same variable.

**`tool.call`.** This hook runs whenever Claude is about to use a tool. The `$.ui.invalidate('ui.render')` call asks for the interface to be drawn again so that the new count shows. Returning `next(e)` with the event untouched lets the tool run as usual.

**`ui.render`.** The `{ component: 'Spinner' }` filter ties the hook to spinner draws. The built-in spinner is kept and text follows its word, giving `Thinking · tool calls: 3…`.

**Reach.** This code only counts and decorates, but a loaded mod can do far more. It can see each prompt and tool call, rewrite them, submit prompts in your name, message your other sessions, approve a tool call before you're asked, and spend your plan or API key usage on model calls.

**Request before anyone installs.** Get the plugin's files, run `claude plugin validate` on its directory (for example `claude plugin validate ./some-mod`), and attach the output. Without running the mod, it lists handled events on the `hooks:` line and requests to Claude Code on the `calls:` line.